Can an agent read a transit authority's timetable site while the scripts it writes stay unable to contact that site? A developer building a commute planner hoped so, picturing page reading and code execution as having separate permission lists. In a Claude Managed Agents environment with `limited` (deny-by-default) networking, `allowed_hosts` serves both. The `web_search` and `web_fetch` tools run on Anthropic's servers and need the host in `allowed_hosts`, and a host added for these tools is also open to the sandbox, the container in which the agent's code runs:

```json
{
  "networking": {
    "type": "limited",
    "allowed_hosts": ["timetables.example.com"]
  }
}
```

This entry lets `web_fetch` read the timetables and lets the sandbox reach that host. An exact hostname opens less than `*.example.com`, which matches every subdomain. The site also goes in the tool's `allowed_domains`.